A developer maintains the gateway that her company's Office users reach Claude through. She wants a dashboard that groups traffic by conversation and by person, and she has been guessing at groupings from timestamps.

Claude for M365 already labels its traffic. Each request for a model response carries the name of the add-in, a random identifier for the device, and a session ID. For a chat message, the session ID is the conversation's ID, so it groups chat traffic by conversation.

Grouping by person is different. Requests carry the user's account ID only with a Claude account sign-in. Her gateway is a third-party platform deployment, like one on Vertex AI, Bedrock, or Azure, and there requests carry no account ID and no email address. Helper requests use a differently built session ID, and the add-in's short test requests carry none of these values.